**Q: What's the quickest way to get a remote MCP server onto a real HTTPS URL?**

Cloudflare Workers, according to the remote HTTP scaffold reference in the `build-mcp-server` skill of Anthropic's `mcp-server-dev` plugin. The skill calls it the fastest path: two commands take you from zero to a live `https://` URL on the free tier. One condition matters if you already started from the skill's Express-based TypeScript server. The Cloudflare route uses a Workers-native scaffold, not Express, and it is covered in a separate reference file, `deploy-cloudflare-workers.md`. The Express scaffold is deployed differently, on any Node host such as Render, Railway, Fly.io or a VPS.